**How can I tell that a Managed Agents session stopped early, for example on a refusal?**

*The agent went idle with less output than I expected. Is there a field that explains it? Using the Rust crate.*

There is. In the Rust SDK for Claude Managed Agents (beta), the `SessionStatusIdle` stream event has an optional `stop_details` field that reports an early stop such as a refusal. Calling `kind()` on the details gives you the name of that kind. Since the field may be absent, unwrap it with `if let`:

```rust
use anthropic::types::beta::sessions::events::BetaManagedAgentsStreamSessionEvents as Event;

match event {
    Event::SessionStatusIdle(idle) => {
        if let Some(details) = &idle.stop_details {
            eprintln!("Stopped early: {}", details.kind()); // such as a refusal
        }
    }
    _ => {}
}
```

`stop_details` is separate from `stop_reason`, the field on the same event that tells your loop whether to exit.